**Letting code owners watch a fix while the original thread keeps a link**

Suppose a bug was reported in a general Slack channel, and the owning team should see the fix unfold in its own channel. The people in the first thread still need a way to keep up. Claude Tag meets both needs: the owners watch the work as it happens, and a link appears in the original thread. The requirements are two public channels and a target that you and Claude both belong to. The command is `!fork`, with the fix prompt written into the fork.